Four AWS accounts are on an infrastructure engineer's list at a mapping-software company, all to be connected to the main Anthropic organization. One is an AWS GovCloud (US) account, one is the standard account associated with it, one is already used by the company's Claude Platform on AWS organization, and one hosts an internal coding helper.

Linking happens in Anthropic's Verification Portal, but three of the four need a conversation first. Contact the Anthropic account team before linking when:

- the account is an AWS GovCloud (US) account or its associated standard account, or
- another of the company's Anthropic organizations already uses the account, such as the one behind Claude Platform on AWS or Claude Models on Google Cloud (Anthropic managed).

Neither condition covers the coding helper's account. It still needs the remaining checks, such as whether it already has zero data retention or a data retention exemption.